A data engineer has watched language models garble totals when she feeds them long spreadsheets, and she wants to hear from someone who tested models on that kind of workload. Maksim Gorev, AI Engineer at Triple Whale, described his company's experience in Anthropic's case study, where Claude 3.7 Sonnet was the default agent model. He said the agent workflows analyze "up to 150,000 tokens worth of dashboards and metrics." He continued: "Most AI models lose context when processing large volumes of numerical data, but Claude consistently maintains accuracy and provides trustworthy insights. During our evaluations, Claude produced the most reliable results without distorting figures." This is Gorev's account of Triple Whale's own evaluations, and it addresses the failure she has seen, numbers changing as the input grows.